# Troubleshooting: `HeaderMismatch` (`-32020`) on MCP Events Requests

**Applies to:** clients and servers that use the MCP Events extension proposal (SEP-3415, created 2026-10-05, status Final) over the Streamable HTTP transport. The current MCP specification governs anything changed after finalization.

**Symptom.** A call to `events/poll`, `events/stream`, `events/subscribe` or `events/unsubscribe` returns HTTP `400 Bad Request` with `HeaderMismatch` (`-32020`).

**Is this a vendor-specific code?** It is not. The core specification splits the JSON-RPC implementation-defined range in two. Codes `-32000` to `-32019` belong to implementations and the specification never defines them, while `-32020` to `-32099` are allocated in sequence by the specification.

**Cause 1: the event name header.** The `Mcp-Name` header has to repeat `params.name`, the event name. The server rejects the request when the header is missing or holds another value. Check the encoding too: a name that cannot be safely represented as a plain ASCII header value MUST be sent in the transport's Base64 sentinel format.

**Cause 2: an argument header.** Properties that the event type's `inputSchema` marks with `x-mcp-header` are mirrored in `Mcp-Param-*` headers. The server compares those headers with the request body and rejects a mismatch with the same status and code. A client that gets this error SHOULD call `events/list` again, read the current `inputSchema`, and retry with the headers it calls for.

**Related symptom: an event type is missing from the list.** If the event type does not show up in the client's `events/list` result, look for a warning in the client log. Annotation values must satisfy the transport's constraints. A client MUST leave out an event type whose annotations break them and SHOULD log a warning when it does.